`content_scan` is an object in the example response of the Get Plugin endpoint (`GET /v1/organizations/plugins/{plugin_id}`) of the Claude Plugins API. It holds a `status` such as `completed`, an `assessment` such as `warn`, and a `reason` such as `credential_exposure`. The same Plugin also carries `reach` (`contained` in the example), `organization_installation_preference` (`auto_install`) and the boolean `organization_installation_preference_inherited`. The Plugins API is for Claude Enterprise organizations without HIPAA readiness enabled.